# How to move an MCP server from experimental tasks to the Tasks extension

These steps are for a Model Context Protocol (MCP) server that implemented the experimental `2025-11-25` tasks feature and is adopting the Tasks extension under protocol version `2026-06-30`. They follow SEP-2663 (created 2026-04-27), a Final proposal kept as a historical record; confirm each requirement against the current MCP specification.

1. **Replace the capability declarations.** `tasks.requests.*`, `tasks.cancel` and `tasks.list` do not belong to the extension. If your server advertised them, it MUST switch to declaring `io.modelcontextprotocol/tasks`, and it MUST NOT go on advertising the old ones under any protocol version that includes the extension.
2. **Stop reading `task` on `CallToolRequest`.** The parameter is removed. Servers MUST ignore it like an unknown field instead of taking it as an opt-in. The server now decides, request by request, whether to create a task for a client that signals support.
3. **Retire `tasks/result`.** The method is removed, and a client that calls it MUST receive `-32601` (Method Not Found).
4. **Handle clients that declare only legacy `tasks.*`.** Under `2026-06-30`, your server MUST treat them as non-declaring for the extension. If it still supports the `2025-11-25` Tasks specification alongside the extension, it SHOULD let those clients use `tasks/get` and `tasks/cancel` on tasks that the legacy flow created.
5. **Compare with working code.** The reference implementation is in mcpkit at github.com/panyam/mcpkit. The file `core/task_v2.go` holds the implementation, and `examples/tasks-v2` shows it in use.